**The `tools/call` request in MCP**

`tools/call` is the Model Context Protocol (MCP) method that invokes a tool on a server. In version 2026-07-28 the client passes the tool's `name` and its `arguments`. This request omits `_meta` for brevity, although real requests MUST include the required `_meta` fields:

```json
{
  "jsonrpc": "2.0",
  "id": 2,
  "method": "tools/call",
  "params": {
    "name": "get_weather",
    "arguments": {
      "location": "New York"
    }
  }
}
```

The specification's successful example result contains `"resultType": "complete"`, a `content` array with an item of `"type": "text"`, and `"isError": false`.